The threads of a workflow run in Claude Managed Agents (beta) share the session's container and files. A thread has its own conversation context, but that isolation does not extend to the filesystem. When a dynamic workflow includes agents that are meant to judge independently, their prompts have to keep them away from each other's files, and a review of the workflow should confirm that the prompts do so.